Lucía coordinates a museum's new exhibition, which moves through stages of research, loans, installation and opening. Her team records each stage in Zoho Projects. The plan has shifted, so she needs to review the stages, add one for conservation work and revise the installation stage, ideally from a conversation with Claude.

Her stages are kept as phases, and the Zoho Projects plugin for Claude manages phases with five MCP tools, the named operations through which Claude controls Zoho Projects data. Her review falls to the three retrieval tools, which are `getPhases`, `getProjectPhases` and `getPhaseDetail`. Adding the conservation stage corresponds to `createPhase`, and revising installation corresponds to `updatePhase`.

The name `getPhaseDetail` ends in the singular "Detail". That differs from the plugin's similar tools for other objects, such as `getProjectDetails` and `getTaskDetails`, which end in "Details".